Amendment-history, the commercial-legal plugin skill in Anthropic's claude-for-legal repository, tells Claude to work out from the request itself whether to summarize all changes or trace one provision. Claude is not to ask which mode to run unless the request is genuinely ambiguous. In that case the skill allows one question: "Summary of all changes across the contract, or trace a specific provision — like indemnity, liability, or termination?"